Finding out what a Claude Enterprise custom role allows means reading its permission rows, each pairing a `resource` with an `action`. This row grants `use` of one connector tool:

```json
{
  "type": "rbac_role_permission",
  "resource": {
    "type": "connector_tool",
    "connector_id": "mcpsrv_01WxYzAbCdEfGhIjKlMnOp",
    "tool_name": "search_tickets"
  },
  "action": "use"
}
```

Other rows can apply to a connector OAuth scope, a single connector, every connector, or the organization's product features. The Admin API returns them, given the `read:members` scope, from `GET /v1/organizations/rbac_roles/{rbac_role_id}/permissions`, called in the Python SDK as `client.beta.organization.rbac_roles.permissions.list(role_id, limit=20)`.